Copying a Claude Code session over to Claude Desktop became possible for API key and Console account sign-ins during the week of December 14–18, 2026, as Anthropic's changelog reported. Nothing is copied until the user has been asked. A user signed in either of those two ways starts the copy by typing this command in Claude Code:

```
/desktop
```